**We hand-tuned four worker agents and want them to be the only delegates, in ordinary delegation and in workflow runs alike. Would `subagents: {"type": "disabled"}` lock that down? (Claude Managed Agents beta, `multiagent_20261001` type.)**

It would go too far: `subagents: {"type": "disabled"}` turns off the roster, the list of agents your coordinator can delegate to, along with everything else under it. The narrower setting is `subagents.inline_agents`, which is enabled by default and lets the agent delegate to agents it defines itself. Set it to `{"type": "disabled"}` and your roster of four stays usable.

With dynamic workflows on, that covers only half of your goal. Also set `inline_agents` to `{"type": "disabled"}` under `workflows`, and list the workers in `workflows.predefined_agents`.